**Q: Since mid-conversation system messages don't need a beta header, I assume they work on every Claude model?**

That doesn't follow. The Claude Messages API does accept a `role: "system"` message partway through the `messages` list without any beta header, but only on models that support it. The absence of a header requirement says nothing about which models qualify.

In practice there are two separate points to remember. You have nothing to opt into on the request side, and you do need to confirm that the model named in your request is a supporting one. Check again if your application switches between models. Also keep such a message out of the first position, because the first entry in `messages` must have the role `user`.